# Decision guide: effort and thinking display in the Claude Agent SDK for Python

Three releases affect how an application sets Claude's effort level and whether it receives thinking text. Match the need to the feature.

| Need | Use | Added in |
|---|---|---|
| Request `"xhigh"` effort | `effort` on `ClaudeAgentOptions` or `AgentDefinition` | 0.1.74 |
| Annotate a variable holding an effort level | `EffortLevel` | 0.2.82 |
| Receive summarized thinking text from Opus 4.7 | `display` on the `ThinkingConfig` types | 0.1.65 |

**Should you set `"xhigh"`?** Version 0.1.74 added the value to the `effort` Literal in both `ClaudeAgentOptions` and `AgentDefinition`. That release described it as specific to Opus 4.7, with other models falling back to `high`.

**Should you write your own Literal?** On 0.2.82 or later there is no need. That version exported `EffortLevel` from the package root as a public type alias for `"low"`, `"medium"`, `"high"`, `"max"` and `"xhigh"`, intended for downstream SDK wrappers and type annotations.

```python
from claude_agent_sdk import ClaudeAgentOptions, EffortLevel

level: EffortLevel = "xhigh"
options = ClaudeAgentOptions(effort=level)
```

**Is thinking text missing with Opus 4.7?** At version 0.1.65, the default display behavior of Opus 4.7 was `"omitted"`. That release added a `display` field to the `ThinkingConfig` types, which the SDK forwarded to the CLI as `--thinking-display`. Callers could then override the default and get summarized thinking text. The `display` field is a different setting from `effort`, so an application that wants both sets each one.